# Counting tokens for a fleet of agents

Suppose an organization runs three Claude Managed Agents that all call one MCP server through a single `wag` credential, and forty sessions are spread across those agents. A `wag` credential enables workload authorization grants, a beta feature available by request, in which Anthropic signs a short-lived JWT (the grant) and exchanges it for an access token. How many tokens are in play?

The answer is three. Tokens are issued per agent and per credential, and every session of an agent that uses the credential shares that agent's token. Inline agents and outcome evaluations add nothing to the count, because they use the token of the session's agent. If all three agents also used a second `wag` credential, the total would be six.

None of these tokens is fetched in advance. Anthropic asks for one the first time a call needs it, and asks again in two situations: the token is close to expiring, or the MCP server answers with a 401.

This arithmetic matters because Anthropic caps the number of grants it signs for an organization each minute. Once the cap is exceeded, calls that need a new token fail until the next minute begins. The limit is counted for the whole organization, so all three agents draw on the same allowance.

When Anthropic can't obtain a valid token in the middle of a tool call, or the MCP server rejects the token, the session emits an `agent.mcp_tool_result` event with its error flag set. The flag is `is_error`, spelled `isError` in the Java and PHP SDKs and `IsError` in C# and Go.